**The location setting and why it stays at `global`**

Location is one of the client settings for Claude Models on Google Cloud (Anthropic managed), and it appears in the base URL as `locations/global`. Its default is `global`, which is also the value to keep. The setting is separate from where inference runs. Restricting inference to the US is done differently, by including `inference_geo: "us"` in every request that needs the restriction.